**Picking the general class for leftover Claude API errors**

After the specific error clauses, a handler needs a broad parent class for the remaining Claude API errors. C# supplies `AnthropicApiException` and Java supplies `AnthropicServiceException`. Three Anthropic SDKs offer two bases: PHP has `APIStatusException` and `APIException`, while Ruby and Python have `APIStatusError` and `APIError`. TypeScript code cannot reference `APIStatusError`, since that SDK lacks it, and uses `APIError`.